In the Claude Messages API, fallback credit (beta `fallback-credit-2026-07-01`) is a billing mechanism for retries that follow a refusal. The refused response carries a token. When the request is sent again to a different Claude model with that token attached, the retry is charged as though the conversation had been running on that second model all along. The practical effect is that content already served from the first model's prompt cache is not paid for a second time as a cache write. Some refusals come without a token.